**Claude.ai and Claude Code as Debugging Tools: A Comparison**

On October 28, 2025, Anthropic published "Fix software bugs faster with Claude," which holds that the difficult part of debugging is usually working out why the code broke, not making the fix. The article offers two ways to bring Claude into that work, with the aim of analyzing errors, tracing root causes and implementing fixes faster.

| | Claude.ai | Claude Code |
|---|---|---|
| What it is | A free web interface | A command line tool for agentic coding |
| How it is used | The developer pastes stack traces and describes bugs from any browser, desktop or mobile | It reads error traces, analyzes code across files, runs diagnostic tests and implements fixes |
| What it provides | Specific hypotheses and investigation paths | Multi-step debugging carried out while the developer does other tasks |
| When Anthropic recommends it | As a first pass | When a bug spans the entire codebase |

Anthropic advises beginning with Claude.ai, where the article says the analysis comes from Claude Sonnet 4.5. A first look at error patterns produces hypotheses and shows what to look for before anyone commits to a time-intensive debugging approach. Two of the sample questions are "Here's a test failure from CI. What could be causing it?" and "Why might this Redux selector return undefined sometimes?"

The distinction Anthropic draws for Claude Code is autonomy. Traditional coding assistants wait for the next instruction, whereas Claude Code, according to the article, works through a multi-step debugging workflow on its own and follows debugging trails across the files of a project.